Oleg develops a tutoring app in Go where Claude's replies appear live on screen and calculator functions run along the way. He would like to own the outer loop, so he can draw a divider in the interface between steps.

Step-by-step streaming in the Anthropic Go SDK comes from `BetaToolRunnerStreaming`, the streaming tool runner created with `client.Beta.Messages.NewToolRunnerStreaming`. Two methods work together: `NextStreaming(ctx)` is ranged over to receive events and errors, and `IsCompleted()` serves as the condition of the surrounding loop, which keeps going while it returns false.

```go
for !runner.IsCompleted() {
	for event, err := range runner.NextStreaming(ctx) {
		// Handle streaming events...
	}
}
```

Oleg handles events in the inner loop and adds his divider after it ends. The same runner also offers `AllStreaming(ctx)`, which yields event iterators through a range loop and needs no `IsCompleted()` check.